A developer's weather-briefing agent tidies each model reply before saving it to the conversation history, stripping out anything with no visible text. On Claude Opus 5.6 (`claude-opus-5-6`), the follow-up request that carries a forecast tool's result returns a 400 error.

The cleanup step is a likely cause. Claude Opus 5.6 thinks on every request, and its `thinking` content blocks are empty by default, so a filter for blank content can catch them. When an application returns tool results through the Messages API, it must echo the assistant message exactly as received, empty blocks included. Thinking blocks that are edited, reordered or partly dropped return a 400 error.

The fix is to store the assistant message untouched and send that copy back with the tool result. Filtering out empty blocks belongs in the display code, which leaves the history intact.